A freelance web developer wants AI help with a client's broken contact form. She is unsure whether to ask in a browser or set something up in her terminal.

Anthropic's October 2025 article "Fix software bugs faster with Claude" presents two ways to debug with Claude.

Claude.ai is a free web interface, usable from any browser, desktop or mobile. A developer pastes stack traces, describes the bug and gets quick analysis with specific hypotheses and investigation paths. The article names Claude Sonnet 4.5 as the model giving that analysis, and says no setup is required.

Claude Code is a command line tool for agentic coding, meaning that it works through multi-step debugging workflows on its own. It requires npm installation and the Claude API or a Claude subscription.

For one error message, she can paste it into Claude.ai. A multi-file investigation suits Claude Code.